Every time Kenji has Claude Code run his full test suite, pages of output land in the conversation and stay there for the rest of the session. He has started running tests in another window and pasting in only the failures.

Delegating the run to a subagent, a helper that Claude hands work to, replaces that workaround. Long output such as a full test run or a wide search stays out of the main conversation. Kenji can simply ask for a subagent in his prompt.

Subagents in Claude Code pay off in three other situations too. Independent pieces of work can run at the same time, so the whole task finishes sooner. A subagent can act as a reviewer that hasn't seen how the code was written. It can also receive fewer tools than the main session has, like a reviewer that reads but cannot edit.